**Nested or top level: placing the ID in Bedrock calls**

Code that calls Claude through Amazon Bedrock's `Converse` or `InvokeModel` operations has two possible places for the user profile ID that ties a request to an end customer. Nesting it inside the `additionalModelRequestFields` object is the form for `Converse`. Leaving it unnested in the body is the form for `InvokeModel`. The field name is `user_profile_id` in both. An `InvokeModel` body includes it like this, with the remaining fields left out:

```json
{
  "user_profile_id": "uprof_011CZkZCu8hGbp5mYRQgUmz9"
}
```